**Q: Can my script log what each `claude -p` call costs, or do I need to open the usage dashboard?**

The script can read it directly. Run Claude Code with `--output-format json`, and the response includes `total_cost_usd` along with a per-model cost breakdown:

```bash
claude -p "Summarize this project" --output-format json | jq '.total_cost_usd'
```

Two cautions apply. When you continue an earlier conversation with `--continue` or `--resume`, the run reports the total for the whole conversation, including what earlier runs spent, so adding up those figures across runs would count the earlier spend more than once. Also, both the total and the per-model breakdown are client-side estimates, and they can differ from your actual bill.